**What the `order_by=updated_at` poll does not report**

The `order_by=updated_at` poll of Claude Compliance API remote sessions (Claude Enterprise) has blind spots. Status changes and deletions leave `updated_at` where it was, so the poll shows neither. Rarely, a session's activity time is recorded late or never, and the poll skips that activity without raising an error. Supplement polling by periodically listing all sessions in the default order. Transcript retrieval itself does not depend on the recorded activity time.